An operations analyst is building an inventory of the machine identities her team manages in Anthropic through Terraform. For each one she wants an identifier, some dates, and a way to tell whether it has been retired.

The `anthropic_service_account` resource in the Anthropic Terraform provider (public beta) exposes seven read-only attributes, all Strings, for a service account, which is a named non-human identity in the organization. `id` is the service account's tagged ID. `created_at` records when it was created and `updated_at` when it was last updated. `archived_at` answers her retirement question: if it is set, the service account is archived. The remaining three, `created_by_actor_id`, `updated_by_actor_id` and `archived_by_actor_id`, identify the actor behind each of those events. Because the attributes are read-only, she reads them for her inventory and does not set them in the configuration.